Before each request to Claude, a novelist named Chidi pastes his chapter into a spare document, in case he dislikes the rewrite and wants his old wording back.

Google Docs already keeps what he needs. Every edit made by Claude for Google Workspace (the beta sidebar for Docs, Sheets, and Slides, on Pro, Max, Ultra, Team, and Enterprise plans) is a normal edit in the file's history. To reverse the most recent change, Chidi uses Undo. To go further back, he opens File, Version history, See version history and restores an earlier version. In Docs, Claude's edits land as direct edits rather than suggestions, so if he prefers to review each change first, he can use "Ask before edits".